**Q: I assumed tool definitions were separate from the cached prompt, so I pass `tools=build_tools(user)` to the Claude API and only keep the system prompt fixed. Is that fine?**

No, tools are part of the prefix, and they come first. The Claude API renders a prompt in the order `tools`, then `system`, then `messages`, which puts tool definitions at position 0. Prompt caching is a prefix match, so a difference at some position invalidates every breakpoint at or after it.

When `build_tools(user)` returns a set that varies per user, the prompts diverge at the very start. Your fixed system prompt sits behind that difference, so nothing caches across users. For cross-user cache hits, send every user the same tool list and serialize it deterministically, for example sorted by name.